When a team edits its prompt to make a Claude-powered app cheaper and checks every variant against an eval, the improvements arrive early: the first and second attempts are where the wins show up. A developer several iterations in, still hoping for a large drop in cost, is unlikely to find one through further edits. These edit-and-measure iterations are called prompt rounds, and their front-loaded payoff is part of how an eval-driven cost-reduction search decides when to stop.